**Q: Deals tab columns in crm-autopilot's lightweight CRM? Which one matters most?**

The crm-autopilot skill in Anthropic's Small Business plugin gives the Deals tab of its lightweight CRM (the tracker Claude builds for owners with no CRM) ten columns:

- Deal, a short name the owner recognizes
- Company
- Contact
- Value
- Stage
- Next step
- Next step date
- Last activity, which is auto-updated
- Source, meaning how they found the business
- Notes

Of these, the skill calls Next step "the single most important column." An open deal with no next step, or with a past Next step date, appears on the CRM's Queue tab.